A product manager who tried Claude in Chrome during its pilot is deciding whether to give it another look, and his first question is what has changed about keeping Claude's actions in line. Since the pilot, Anthropic has added a check on Claude's own actions. When the "automatically approve" setting is used, Claude proceeds without asking at every step, and a separate check reviews consequential actions, like submitting a form, sending a message, or downloading a file, against the original request, blocking whatever doesn't match. Anthropic says the result is fewer interruptions while oversight is maintained. The check came after the pilot, so it is new relative to the version he first tried.